**Untested, yet listed with a price**

An option can be skipped in a Claude latency sweep and still appear in the options table, showing its price beside the words "not tried: above your cost limit". That outcome follows when no promising saving, a smaller Claude model for instance, could hold total cost per task inside the limit. Such a saving, a limit with enough room, or a user asking what the option buys would instead add it to model, effort and thinking as a fourth axis. The option is fast mode, priced from the Fast Mode documentation.